Adding type hints to a 3D-printing farm's job runner, a Python developer reaches a function that returns the result of `client.beta.environments.work.worker(...)`. Not knowing what that object is, he annotates it as `Any` and begins drafting an adapter so it can be swapped with the worker imported in another module.

No adapter is needed. In Claude Managed Agents (beta), `client.beta.environments.work.worker(...)` is a factory, a method that builds and returns an object, and what it returns is an `EnvironmentWorker`. That is the same worker class for self-hosted environments that the other module imports directly:

```python
from anthropic.lib.environments import EnvironmentWorker
```

He annotates the return type as `EnvironmentWorker`, and both modules now agree. The factory sits alongside three other client methods for self-hosted environment work: `environments.work.poller`, `environments.work.stats` and `environments.work.stop`.